`MaxIterations` limits how long the automatic tool use loop of `BetaToolRunner` continues. `BetaToolRunner` is the beta tool runner from the `toolrunner` package in the Claude API's Go SDK. The setting should stay in place when handlers contain approval gates: a denial is an error returned from the handler and sent to Claude as a `tool_result` with `is_error: true`, and `MaxIterations` is the setting that bounds the loop around those calls.